**Q: How is the speed-to-lead digest laid out?**

A: The digest is the summary that the speed-to-lead skill, in Anthropic's Small Business plugin, produces for scheduled runs. It opens with this header:

```
## Inbound — <period>

<count> inquiries · median time to draft <time> · oldest draft waiting <time>
```

Four sections follow in a fixed order:

1. 🔥 Leads that need the owner now, each with an action and where and when the page went out.
2. ✎ Drafts waiting for the owner's approval.
3. ⚑ Held messages with no draft, each with a channel on file to verify by.
4. ✓ Replies approved and sent since the last digest.

The digest closes with anything that was unavailable on that run.